To learn which actions were cleared and which were held, the developer of a ferry-timetable assistant wrapped each tool in home-made logging, assuming the platform reported such things only when the server does the judging. The wrapper duplicates what Claude Managed Agents (beta) already emits. Whichever permission policy applies (`auto`, `always_ask` or `always_allow`), the check is written into the call's event. `evaluated_permission` gives the outcome as `"allow"`, `"ask"` or `"deny"`, and `evaluation` is an object whose `type` names the policy behind it. The fields appear on `agent.tool_use`, `agent.mcp_tool_use` and `agent.custom_tool_use` events, covering built-in tools, MCP server tools and the tools an application runs itself.

One platform difference matters if the assistant moves to Amazon Bedrock. There, `agent.custom_tool_use` has `evaluated_permission` only when at least one of the agent's custom tools sets a `permission_policy`, so the logger must cope with its absence otherwise.